# Troubleshooting: a setting reads false, yet the behavior continues

**Symptom.** A value from the Claude Compliance API effective settings endpoint (`GET /v1/compliance/organizations/{organization_id}/settings`) seems to disagree with what members see, often in Claude Code. In the cases below, the setting has a narrower scope than its name suggests.

**`web_search_enabled` is false.** The "Web search" admin setting governs whether Claude can search the web in chat and Cowork. Claude Code is outside its reach, so the value says nothing about that product.

**`skills_enabled` is false, but a developer still runs a skill.** This setting controls skill use in Claude and the syncing of skills and plugins from Claude to Claude Code. Skills and plugins already on a member's computer remain usable in Claude Code, and plugins can still work in some organizations.

**`user_skill_creation_enabled` is false, but local skills exist.** "User-created skills" covers what members upload or create in Claude, not Claude Code skills and plugins kept on their own machine. Skills served by connectors are reported separately, by `skills_over_mcp_enabled`.

**`memory_enabled` is false, but old chats come up.** "Enable memory for your team" reports whether Claude remembers context from each member's own past chats. Searching past chats is not covered by this setting.

**You want to see what Claude Code has been told to do.** The endpoint cannot show it. `claude_code_managed_settings_version` ("Managed settings") returns only an integer version number, and `organization_instructions_configured` ("Organization instructions") only says whether instructions applying to every member have been saved. Neither the managed settings nor the instructions are part of the response.